**A guide to citing claims about Factory and Claude**

Factory builds Droids, Claude-powered systems that automate software development tasks. Anthropic's Factory case study contains several performance claims, and each has its own origin and scope. This guide matches each type of claim to the attribution it needs.

**If the claim is about model quality, attribute it to Eno Reyes.** Factory's CTO and Co-Founder called the Claude 3 model family best-in-class for agentic engineering tasks. His statement that Claude 3 Opus beat comparable models "by a fair margin" refers to a variety of software engineering benchmarks that Factory developed internally. His praise of Claude 3 Haiku, for the most impressive combination of performance and speed, is limited to models in its class.

**If the claim is about the Code Droid's benchmark results, attribute it to Factory's technical report.** The case study cites that report for the finding that the Code Droid, Factory's Droid for implementing features and fixes, delivered state-of-the-art performance on software engineering benchmarks. Keep the qualifier that the Code Droid is powered in part by Claude.

**If the claim is about hours saved, call it Factory's estimate.** The company put the total at approximately 550,000 hours of development time across all customers. The average organization saved about 2,300 hours, which translated to a 20% reduction in development cycle time.

**If the claim is about code churn or cost, attribute it to the case study.** It reported a 3x reduction in code churn from the Droids. It also said they saved customers millions of dollars across the software development lifecycle, without giving an exact dollar amount.